Priya runs engineering at a small logistics software company. Her board keeps asking whether other young companies have actually shipped serious AI features to paying users, and she wants to hear from some that have. She cannot block out a fixed hour for a live event. Anthropic has an on-demand webinar, watchable whenever she has time, titled "Building Products on Claude Opus 4.6 — A Customer Success Story with Shortcut and Hex." It looks at how two companies, Shortcut and Hex, use Claude Opus 4.6 in production, meaning inside products that are running for real, to power what Anthropic describes as sophisticated, complex AI experiences. The recording is at https://claude.com/resources/webinars/building-products-on-claude-opus-4-6-a-customer-success-story-with-shortcut-and-hex.